`RIVET_WEBHOOK_SECRET_TOKEN` is one of the core `.env` keys in the Rivet SDK reference of the partner-built Zoom plugin for Claude. It holds the secret used to verify webhook requests. The key is not needed in every Rivet-based integration: it is listed as required for receiver flows. Its value is the Secret Token shown in the Zoom App Marketplace on the Feature / Event Subscriptions / Access page.

```env
RIVET_WEBHOOK_SECRET_TOKEN="..."
```